**Server-side work with no server-side storage**

Work can run on Anthropic's servers and still leave nothing behind after the response. Three Claude Messages API features behave that way: one returns a second model's output, one searches tool definitions in memory, and one sends compaction results back to be round-tripped without state. Each is eligible for zero data retention, yet an organization with HIPAA readiness enabled must not send protected health information through any of them. They are, in order, the advisor tool (`advisor`), the tool search tool (`tool_search`) and threshold compaction (`context_management`).